# A Conversation About an Upload Limit

*Two engineers discuss a home-repair assistant built on the Claude API, in which users attach many photos. It relies on preserved thinking, meaning that replayed `thinking` blocks verify only against an unchanged conversation.*

**Dana:** Once a chat passes our photo limit, I swap the oldest picture for "[image removed]". Now the diagnosis header says `media_stripped`.

**Ravi:** That pattern covers images or documents in earlier turns that were dropped, downsized or replaced by a placeholder. The kind is `blocks_removed` or `blocks_modified`. Start by downscaling each upload when it arrives, before Claude ever receives it.

**Dana:** What about the pictures our catalog tool returns?

**Ravi:** Put those inside the tool's own `tool_result`. Server-side context editing can then clear them. And use a `file_id` only for bytes that would drift.

**Dana:** The users' photos are in user turns, though, and the limit has to stay.

**Ravi:** Then each crossing of the cap is an edit to the history, and you accept that. Strip deterministically, and go down to the cap minus some headroom. Removing one photo per upload would put you back at the limit on the next attachment.

**Dana:** One log line shows pattern `unknown` with `blocks_removed`. That request removed photos and also cut some old turns.

**Ravi:** `unknown` with `blocks_removed` or `blocks_replaced` means either several edits at once or a shortening that the API doesn't name more precisely. Treat it as truncation or compaction. You could use server-side compaction or context editing, or send a summary and the new turn with nothing older. If you keep the recent turns, strip their thinking in a deterministic, recorded way or send `drop_block`, the `prefix_mismatch_behavior` mode that discards blocks that fail the check.